**Q: Where exactly does the system message with my re-declared rules go once a compaction summary leads the conversation?**

Near the end, not next to the summary. For on-demand compaction on the Claude API (beta `compact-2026-09-04`), restate instructions and tool changes on the first request that adopts the `compaction` block, directly after that request's new `user` turn. In Python:

```python
messages = (
    [{"role": "assistant", "content": [compaction_block]}]
    + kept_turns
    + [new_user_message, redeclaring_system_message]
)
```

`kept_turns` are the messages appended after the compaction request was sent, and `redeclaring_system_message` has `role: "system"`. Leave it in that position on later requests. Placing a system message between the block and the kept turns breaks the kept turns' thinking. Skip the tool changes if the block has a `tool_changes` field, since those carry over by themselves.